Token lifetime in Resumable Messages, a Claude Platform beta feature, is 24 hours. The clock starts with the response that returned the resumption token, the value a later request sends to continue the paused turn, so the turn has to be resumed inside that window. One kind of token follows a much shorter schedule: an `available_on_other_model` token expires after 5 minutes.